# How to Point the Zoom Meeting SDK for Web at ZFG or the China CDN

The zoom-meeting-sdk-web skill in the partner-built Zoom plugin (anthropics/knowledge-work-plugins) explains how to configure the Zoom Meeting SDK for Web for Zoom for Government (ZFG) and for the China CDN.

## Zoom for Government

Choose one of two routes. The first is to install the ZFG-specific npm package, which the skill's example pins like this:

```json
{
  "dependencies": {
    "@zoom/meetingsdk": "3.11.2-zfg"
  }
}
```

The second is to set the ZFG endpoints by hand. Client View, the full-page mode, needs a library call and a `webEndpoint` option:

```javascript
ZoomMtg.setZoomJSLib('https://source.zoomgov.com/{VERSION}/lib', '/av');
ZoomMtg.init({
  webEndpoint: 'www.zoomgov.com',
  ...
});
```

Component View, the embeddable mode, takes both settings as options of `client.init`:

```javascript
await client.init({
  webEndpoint: 'www.zoomgov.com',
  assetPath: 'https://source.zoomgov.com/{VERSION}/lib/av',
  ...
});
```

## China CDN

Loading the SDK from the China CDN uses the same `setZoomJSLib` function with another host. Order matters, because this line must run before `preLoadWasm()`:

```javascript
// Set before preLoadWasm()
ZoomMtg.setZoomJSLib('https://jssdk.zoomus.cn/{VERSION}/lib', '/av');
```

## Authorization for the join

Endpoint settings are separate from the credentials passed at join time. The skill states that beginning March 2, 2026, an app that joins meetings outside its own account must be authorized. It names two tokens for `ZoomMtg.join`. An App Privilege Token (OBF), which it recommends for bots, goes in `obfToken`. A ZAK token, meant for host operations, goes in `zak`.